**Q: How do the two Haiku generations compare on prefill, thinking budgets and `temperature`? Does API version matter?**

Claude Haiku 4.5 is the permissive one. It accepts `budget_tokens` and an assistant prefill (starting the assistant turn yourself) on every API version, and it accepts `temperature`, `top_p` and `top_k` only on version `2023-06-01`.

Claude Haiku 5.5 returns a 400 for `thinking: {type: "enabled", budget_tokens: N}`, for a prefill, for a non-default `temperature` or `top_p`, and for any `top_k`. On API version `2026-10-21` the rule tightens, and Claude Haiku 5.5 rejects any value of all three sampling parameters, defaults included.